Dmitri runs observability for a software company whose monitoring stack already speaks OpenTelemetry. He wants his collector on record for the company's Claude organization, and later he needs to check which endpoints cover a particular team's workspace.

Telemetry destinations in the Claude API's beta Organization reference handle both jobs on one path:

```
POST /v1/organizations/telemetry_destinations
GET  /v1/organizations/telemetry_destinations
```

Sending `POST` registers an OpenTelemetry destination for the organization. Sending `GET` lists the organization's destinations with the newest first, so the one Dmitri just registered appears at the top. The list can optionally be narrowed to only the destinations that cover given workspaces, which is how he checks the coverage for that one team.